**`Project` and `WorkspaceID` in the Go client**

`Project` and `WorkspaceID` set the Google Cloud project and the workspace in the beta Go client for Claude Models on Google Cloud (Anthropic managed), and they take priority over environment variables.

```go
import "github.com/anthropics/anthropic-sdk-go/v2/googlecloud"

client, err := googlecloud.NewClient(ctx, googlecloud.ClientConfig{
	Project:     "orders-app",
	WorkspaceID: "wrkspc_...",
})
```

The C# spelling differs by one letter's case: `Project` and `WorkspaceId`, on `GoogleCloudClientOptions`. Java uses method calls, `.project()` and `.workspaceId()`, on `GoogleCloudBackend.builder().fromEnv()`.